**Q: Claude Code gave me a weak result. Bigger model or more effort?**

That depends on why the result fell short. Anthropic's webinar "Maximizing Value from Claude Code" treats the model and the effort level as two separate dials and gives a simple heuristic for each. If the model didn't know enough, move to a larger model. If it didn't try hard enough, raise the effort level. In the webinar's own shorthand: "didn't know enough → larger model; didn't try hard enough → higher effort." So look at the weak output first and decide whether knowledge or effort was lacking. Timing matters as well, because the same webinar lists model and effort changes among those that break the prompt cache.